A legal operations manager asks Claude to push 500 contracts through the team's licensed review software and expects the extraction to start on its own. The ai-tool-handoff skill, in the corporate-legal plugin of Anthropic's claude-for-legal repository, does not run Luminance or Kira. It manages the handoff and the QA (quality checking of the results), while a human or the tool's own interface runs the extraction. In practice, the skill has Claude prepare the batch and generate either load instructions or a load request, depending on who loads documents according to `~/.claude/plugins/config/claude-for-legal/corporate-legal/CLAUDE.md`. When the tool returns results, the skill applies the configured trust level and then the judgment step. The manager therefore still needs someone, or the tool's interface, to perform the extraction between those two stages.